**Hiding a public member, exposing a private one**

A tool class sometimes has a `public` getter meant for other application code and not as a tool input. To keep such a getter, or a `public` field, out of the parameter schema that the Anthropic Java SDK derives for the beta `addTool()` method, mark it with `@JsonIgnore`. The reverse need, a field or getter that is not `public` yet should count as a parameter, is met by `@JsonProperty`.

```java
static class ConvertCurrency {

    @JsonProperty
    String targetCurrency;     // package-private, now a parameter

    @JsonIgnore
    public String getLogLabel() {
        return "convert";
    }
}
```